To track approval rules, a ski resort's lift-maintenance team keeps a spreadsheet of what each agent is supposed to allow, filled in from memory. The agents run on Claude Managed Agents on Amazon Bedrock (beta), and the backend is written in Go.

The real values come back from the service. Creating or updating an agent returns a response that shows each toolset's permission policy, the rule for whether its calls run, wait or are denied. In Go and C# the field is `DefaultConfig.PermissionPolicy`. Java and PHP call it `defaultConfig.permissionPolicy`, and in Python it is `default_config.permission_policy`. Reading it reveals which default a toolset got when the request set none.

One of the team's agents was made in the Amazon Bedrock console. The console sets its own values, so that agent has to be read back too.